**I came across a folder called `backend-conventions` in Anthropic's Terraform provider repo. What is it?**

It holds a sample skill, a `SKILL.md` file of instructions for an agent, and it belongs to the `examples/managed-agents/coding-agent` example in the GitHub repository anthropics/terraform-provider-anthropic. The file opens with YAML frontmatter that gives the skill a name and a description:

```yaml
---
name: backend-conventions
description: House rules for the backend monorepo — apply them to every change and review.
---
```

The description frames the skill as a team's house rules for a backend monorepo and says they apply to every change and every review. Below the frontmatter, the body lists rules on TypeScript, tests and commits.